Hosting a Claude Code plugin marketplace means pushing the marketplace directory to a git host. That directory holds `.claude-plugin/marketplace.json`, the file that lists your plugins and where to fetch each one. Push it once you can install a plugin from the marketplace on your own machine. The repository can be private, and anyone with access can register it in Claude Code and install your plugins.